After revising his fellowship plan twice, a computational biologist wants to know whether it is finally sound enough to submit. He is looking for positive signs, not just the absence of problems.

The risk assessment skill in Anthropic's bio-research plugin gives five "good shape" indicators for a research project. The highest-risk tests happen in the first 6 months. Multiple paths to success exist. There are clear plans for what to do if key assumptions fail. Risk is distributed across the timeline. The work tests assumptions rather than confirming hopes.

He can use them as a checklist. If his most uncertain analysis sits in month 20, the first indicator fails and that test should move up. If the plan has no fallback for a failed key assumption, he needs to write one before calling it ready.